**Worked example: from an existing API to a shared MCP server**

Suppose your team has built an API, and colleagues would like Claude to be able to use it. The tool for this job is an MCP (Model Context Protocol) server, which can link Claude to any API that you can access.

The Claude Academy course at academy.claude.com/courses/build-an-mcp-server covers this starting point: an API that already exists, such as your team's, and a server to be built for it. Its lessons use a fictional company as the running case. The company wants its staff to book meeting rooms by asking Claude, so it builds an MCP server to make that possible. Learners follow the case with nothing to download or run.

The three skills that the course teaches map onto your own project as follows.

- **Writing MCP tools.** The fictional company's server is built for booking rooms. Your tools would be written for the API that your team already has.
- **Testing the tools.** The course teaches how to test the MCP tools that you write.
- **Hosting the server.** Your colleagues are the reason for the project, and the course shows how to host an MCP server so that other people can use it.

After finishing the course, you would know how to do all three, and you could apply them with your team's API in the place of the meeting-room example.